**One file for gateway sign-in, host-supplied policy, and locks**

Consider a fleet where Claude Code signs in through a Claude apps gateway, accepts parent settings from launching apps such as Claude Desktop, and keeps those settings near restriction-only. MCP servers are limited to an internal host, sandbox traffic to `github.com` and `*.npmjs.org`, and the home directory is unreadable apart from `~/projects`. This managed settings file expresses that with `parentSettingsBehavior: "merge"` and every `allowManaged*Only` lock:

```json
{
  "forceLoginMethod": "gateway",
  "forceLoginGatewayUrl": "https://claude-gateway.internal.example.com",
  "parentSettingsBehavior": "merge",
  "allowManagedPermissionRulesOnly": true,
  "allowManagedMcpServersOnly": true,
  "allowManagedHooksOnly": true,
  "allowedMcpServers": [{ "serverUrl": "https://mcp.internal.example.com/*" }],
  "sandbox": {
    "network": {
      "allowManagedDomainsOnly": true,
      "allowedDomains": ["github.com", "*.npmjs.org"]
    },
    "filesystem": {
      "allowManagedReadPathsOnly": true,
      "denyRead": ["~/"],
      "allowRead": ["~/projects"]
    }
  }
}
```